Two items have to accompany every call that manages federation on Claude Platform. One is the API version header. The other is an OAuth bearer token with the `org:admin` scope. This holds for all three Workload Identity Federation resource types under `https://api.anthropic.com/v1/organizations/`: service accounts, issuers, and rules. Although these paths share a prefix with the rest of the Admin API, an Admin API key passed in `x-api-key` is the wrong credential for them and is not accepted.